**Stale inquiries under the claude-for-manufacturing intake form contract**

A stale inquiry, in the intake form contract of Anthropic's claude-for-manufacturing plugin, is one that has gone stale waiting on the customer. Staleness is a value of the `inquiry_state` field and carries no ruling on the bid. For decision purposes such an inquiry is still `open`, and its `bid_decision_state`, the field that records whether a human has ruled, is still `draft`.